The owner of a family furniture business tracks two trademarks himself and has no lawyer to ask whether a renewal really went through. He uses the portfolio skill in the ip-legal plugin of Anthropic's claude-for-legal repository. When a non-lawyer tries to record a filing with `/ip-legal:portfolio --update`, the skill's consequential-action gate asks whether the filing was confirmed, and it also says where to find a licensed attorney, solicitor, barrister or other authorised legal professional. It names the professional regulator's referral service as the fastest starting point:

- in the US, the state bar
- in England & Wales, the SRA or the Bar Standards Board
- in Scotland, Northern Ireland, Ireland, Canada or Australia, the Law Society
- elsewhere, the jurisdiction's equivalent

His business is in Ontario, so he starts with the Law Society, leaving the unconfirmed renewal unrecorded for now.